# Briefing: AI-Powered Extensions and Dxdocs in the DevExpress Office & PDF File API Plugin

**What the plugin is.** The Claude marketplace lists DevExpress Office & PDF File API as a plugin that provides DevExpress Office File API skills. Its field is headless .NET document automation, in which .NET code handles documents programmatically with no user interface involved.

**The AI-Powered Extensions skill.** One of the included skills has the identifier `devexpress-office-file-api-ai-powered-extensions`. It is for building .NET applications with the DevExpress AI-Powered Extensions for Office File API. According to the listing, these extensions add "NLP-powered document processing capabilities", NLP being natural language processing. Three capabilities are named for Word:

- proofreading
- translation
- text transformation

All three act on the language inside a document. A team whose .NET application has to translate the text of a Word file, or check it for errors, would look to this skill.

**The Dxdocs component.** The plugin's contents are not limited to the skills whose names begin with `devexpress-office-file-api-`. It also includes Dxdocs, which appears first under "What's included" on the listing and connects to `api.devexpress.com`.

**Points to retain.** The plugin targets .NET and headless automation. Proofreading, translation and text transformation for Word come through the AI-Powered Extensions skill. The address that Dxdocs connects to is `api.devexpress.com`.